`ANTHROPIC_AUTH_TOKEN`, when it is the only way a Claude Code user authenticates behind an LLM gateway, can make fast mode look switched off. With no claude.ai login, no API key and no cached successful availability check, Claude Code doesn't send the request that checks fast mode availability. It treats the feature as disabled and shows "Fast mode has been disabled by your organization". The message can appear even when the organization has fast mode enabled.